The GL Reconciler plugin for Claude, where GL stands for general ledger, comes with four skills: audit-xls, break-trace, gl-recon and xlsx-author. Its marketplace listing also shows one more item under "What's included," set apart from those four skills. This separate component is named gl-reconciler and covers reconciling the general ledger to the subledger for a trade date.